**Q: We closed our only office in one state. How do I take it out of the employment-legal profile?**

The `customize` skill in Anthropic's claude-for-legal employment plugin has a guardrail that reads "Never delete a section," so Claude is not meant to strip the entry out. When you ask to "remove" a jurisdiction through `/employment-legal:customize`, the skill tells Claude to offer this marker instead:

```
[Not currently staffed — retain rules for re-entry]
```

As its wording indicates, the marker keeps that state's rules in place in case you return. Claude is also instructed to explain the consequence of the other setting, `[Not configured]`: going to that value will drop state-specific flagging.